A banker working on the pricing of a public offering has a peer spreadsheet that has grown to eighteen measures, and readers keep losing track of the point. The comps-analysis skill in the market-researcher plugin of Anthropic's financial-services GitHub repository gives Claude a sizing guide called the "5-10 Rule".

It calls for 5 operating metrics: Revenue, Growth and 2-3 margin or efficiency metrics. To these it adds 5 valuation metrics: Market Cap, EV (Enterprise Value) and 3 multiples. The total is 10 columns, which the skill describes as "Enough to tell the story, not so many you lose the thread".

The skill also sets a warning level: "If you have more than 15 metrics, you're probably including noise. Edit ruthlessly." At eighteen, the banker's sheet is past that level, and the rule points toward cutting it to five operating and five valuation metrics.